A general counsel hears that an agency has published an early notice asking for public input, and she asks her team whether the company must change anything now. According to the reg-feed-watcher skill in the regulatory-legal plugin of Anthropic's claude-for-legal repository, this kind of notice creates no obligation yet.

The skill calls two document types pre-rule items: the ANPR (Advance Notice of Proposed Rulemaking) and the RFI (Request for Information). They don't change the law or impose requirements, so their compliance impact is zero until a rule issues. They still matter for two reasons. Each carries a real comment deadline, and each signals the direction the regulator is taking. The skill therefore describes them as review-worthy for strategy, not for compliance, and handles them as a separate branch from proposed rules (NPRMs).